**Spend caps (Linked billing, Claude Platform OAuth)**

Spend caps are among the things that customers see when an app uses Linked billing in Claude Platform OAuth, along with the approval page and emails. Since the caps are visible to customers, a developer who knows about them is better placed to support those customers. The behavior of Claude Platform OAuth can change, because it is a Beta Service: prerelease software that might not be suitable for production use.